The maintainer of a company knowledge assistant is tired of typing the tunnel's long hostname into every routing entry. He would like to write just `wiki` and have requests find the right server.

In the proxy configuration for MCP tunnels on Claude Platform (research preview), `tunnel_domain` makes short keys possible. It holds the base domain assigned to the tunnel. Once it is set, route lookup strips that suffix from incoming hostnames, so keys in the `routes` map can be bare subdomains:

```yaml
tunnel_domain: <tunnel-domain>
routes:
  wiki: http://10.0.0.5:8080
```

Here `<tunnel-domain>` stands for the tunnel's assigned domain. The field is required whenever route keys are bare subdomains. If he leaves it empty, every key in `routes` must be an exact full hostname, and a short key like `wiki` does not meet that rule.